A security engineer at a logistics company runs endpoint software that scans the text of process command lines on Windows laptops. In a test she notices that a pattern inside one of Claude Code's long shell commands was never flagged, and she suspects the text was cut in two before her tool saw it.

Her suspicion matches how Claude Code works on Windows: it can split a long Bash command into multiple arguments on the Git Bash command line. A tool that matches command-line text can miss text in a split command, for example text that spans two arguments. The managed setting `disableWindowsBashCommandSplit` stops the split. She sets it to `true` in managed settings, the settings an organization deploys, on machines running Claude Code v2.1.319 or later.

```json
{
  "disableWindowsBashCommandSplit": true
}
```

The cost is that a long command passed as a single argument can be truncated.